For a Claude Managed Agents session, `terminated` says that the session is over and says nothing about the outcome. The state is irreversible, and the session can no longer be used. Two different paths lead there: the session completed, or it ran into an unrecoverable error. Since both produce the same status, `terminated` alone is not evidence of failure. A client that needs the outcome fetches the session to see which of the two occurred.